**A conversation about an existing Compliance API collector**

Two engineers maintain a collector that feeds the Activity Feed of Anthropic's Compliance API into their security information and event management (SIEM) system. They have been asked to add Security posture events.

**Ines:** I assumed we would build a second collector for this.

**Tomas:** Look at the request first. Does it send `activity_types[]`?

**Ines:** No, it calls `GET /v1/compliance/activities` for everything.

**Tomas:** Then these activities already come to us. Their type is `org_security_control_attestation_updated`, and we would be excluding them only if a filter left that type out.

**Ines:** So there is nothing to do?

**Tomas:** There are two things to check: unrecognized values and late activities. Start with the first. What does the handler do with a `type` that it has never seen?

**Ines:** It skips the activity.

**Tomas:** That has to change. An unknown `type` must be passed through, or these activities stop at the handler. The same goes for field values that it doesn't know.

**Ines:** And late activities?

**Tomas:** One of these can become queryable with a `created_at` in the past. If we ask only for newer activities, we miss it, so we need look-back re-reads that skip any `id` we have already stored.

**Ines:** How do we show that it all works?

**Tomas:** Someone attests to a security control, meaning they record a statement about a recommended setting or practice. We run the read loop until the new activity is stored, which may take several runs. After that we run it once more, and the activity must not be stored a second time.